**How do I hit List Eligibility Lists through Google Cloud? We're on the Anthropic managed setup.**

On Google Cloud (Anthropic managed), the request goes to `claude.googleapis.com` under your project's path, and it authenticates with an access token printed by `gcloud`:

```bash
curl -G https://claude.googleapis.com/v1/projects/$ANTHROPIC_GOOGLE_CLOUD_PROJECT/locations/global/claudeOrganization/invoke/v1/user_profiles/eligibility_lists \
    -H 'anthropic-version: 2026-10-21' \
    -H 'anthropic-beta: platform-efs-attestation-2026-11-05' \
    -H "Authorization: Bearer $(gcloud auth application-default print-access-token)" \
    -d 'policy=policy'
```

Set `ANTHROPIC_GOOGLE_CLOUD_PROJECT` to your project, and change the `policy` placeholder to the policy attestation key that names your eligibility list. The response lists that list's versions, newest first. This beta endpoint is available only to platforms that Anthropic has approved for it.